**Q: My Zoom Linux bot gets into the meeting fine. When am I allowed to start pulling raw audio and video, and is there a check I should make first?**

Wait for the in-meeting status, then ask the recording controller. In the quick start of the Zoom plugin's `meeting-sdk/linux` skill, raw data access begins in the `onMeetingStatusChanged` callback once the status is `MEETING_STATUS_INMEETING`:

```cpp
void onMeetingStatusChanged(MeetingStatus status, int iResult) {
    if (status == MEETING_STATUS_INMEETING) {
        auto* record_ctrl = meeting_service->GetMeetingRecordingController();

        if (record_ctrl->CanStartRawRecording() == SDKERR_SUCCESS) {
            record_ctrl->StartRawRecording();
            // subscribe to audio and video here
        }
    }
}
```

The check is `CanStartRawRecording()`. The Zoom Meeting SDK bot calls `StartRawRecording()` only if that returns `SDKERR_SUCCESS`. Starting raw recording is what enables raw data access, so the audio and video subscriptions come after it.